# Worked example: retiring Claude Approvals, Code Review and the GitHub App

Priya holds an Owner role in her Claude organization. The company has decided to stop using Claude Approvals, the check on GitHub pull requests that reports who still has to approve. It also wants to turn off Code Review and uninstall the Claude GitHub App. Priya has to put these three jobs in sequence.

Approvals goes ahead of Code Review, because an Approvals policy can start billed reviews even where Code Review is off. It also goes ahead of the uninstall. If the app were suspended or uninstalled first, or the GitHub organization unlinked, a required **Claude Approvals** check could block merges, and GitHub could keep counting Claude's approving reviews on open pull requests.

She turns off Approvals in four steps:

1. Where GitHub requires approvals, she turns on **Dismiss stale pull request approvals when new commits are pushed**.
2. She takes **Claude Approvals** out of the required checks of each branch protection rule and ruleset.
3. She opens **Organization settings > Claude Ship** at claude.ai/admin-settings/claude-ship and clicks **Block globally** in the **Approve** row, which covers the whole Claude organization. A colleague with the Claude Ship Admin permission could have done this instead.
4. She dismisses Claude's review on each open pull request that Claude had approved.

With Approvals off, Priya turns off Code Review and uninstalls the app. Before the uninstall, she notes that the **Approve** row's **Allow policy files** control is what turns Approvals back on for the Claude organization.